To save time, a team lead emailed her developers a JSON snippet and asked each of them to paste it into their personal configuration so the terminal assistant would use the agency's sign-in. IT pointed out that nothing holds those values in place.

The Claude Code command-line tool, in early access in Claude for Government, uses managed settings for this. They are enforced only from a system file, a macOS configuration profile, or a machine-level Windows policy, and values for the same keys in a user's own settings cannot override them.

On macOS the system file is `/Library/Application Support/ClaudeCode/managed-settings.json`, and a profile uses the `com.anthropic.claudecode` domain. On Windows the file is `C:\Program Files\ClaudeCode\managed-settings.json`, or the policy is a `REG_SZ` value named `Settings` under `HKLM\SOFTWARE\Policies\ClaudeCode`. Each device should use one location.